When values are identical across segments or time periods, when results perfectly confirm the hypothesis, when a rate sits exactly at 0% or 100%, when a count or sum is an exact round number, or when a metric moves by more than 50% period-over-period with no obvious cause, the analysis deserves investigation. These five patterns form the red-flag list in `/validate-data`, the skill in Anthropic's Data Analyst plugin that reviews an analysis before it is shared.